An HR business partner compares a draft investigation summary she produced with one from the company's employment attorney. His carries a privilege marking at the top, and hers says something different. She asks what caused the difference.

Both drafts came from the employment-legal plugin in Anthropic's claude-for-legal repository. The difference traces back to the plugin's cold-start interview, its first-run setup, which asks "Who'll be using this plugin day to day?" That answer sets the work-product header, the label at the top of every termination memo, handbook draft and investigation summary.

Lawyer outputs get the privilege header. Non-lawyer outputs get the "research notes, review with counsel" header. The attorney answered as a lawyer, and she answered as a non-lawyer with attorney access, so her summary is labeled as research notes to review with counsel.